A product manager keeps a backlog of app ideas written up as tickets and wonders whether software could turn one of those tickets into a working application without a developer at the keyboard. A reference design for that idea sits in the GitHub repository anthropics/riv2025-long-horizon-coding-agent-demo. It contains an autonomous coding agent that builds full-stack applications from GitHub issues, using AWS Bedrock AgentCore and the Claude Agent SDK.

The repository was built for the AWS re:Invent 2025 demo and is now archived. It is no longer maintained: no updates, bug fixes or security patches will be made, and issues and pull requests will not be reviewed. Its README asks anyone adapting the code to treat it as a starting point, and to review the IAM policies, the agent's command allowlist and the test-verification gates before deploying to an account with real workloads or data.